Stored prompt bytes are the copy of the rendered `system` prompt that a Claude API application saves with a conversation at its start and resends on every later request. They hold across restarts, deploys, template updates and new client versions, none of which may alter a running conversation's prompt on preserved-thinking models (such as Claude Fable 5.2 or Claude Haiku 5.5), where `thinking` blocks are validated against the prompt that produced them. A fresh render replaces the stored bytes only for a new conversation, a user-invoked reset, or a request after compaction that sends no thinking blocks.